**Deployment review: a hand-started worker in self-hosted Managed Agents**

*Proposal under review:* a team running self-hosted Claude Managed Agents plans to launch `ant beta:worker` directly on a shared build host, serve trusted internal users and untrusted outside users from one deployment, and leave the remaining defaults unexamined.

**Comment 1: the worker is not a sandbox.** A worker takes work from the server and runs the agent's shell and file tools. The agent's `bash` tool is a real shell that inherits the worker process's permissions and network access, and the worker adds no isolation around it. On the build host, the agent could reach whatever that process can reach. Only the thing the worker runs in provides isolation.

**Comment 2: change where it runs.** The Docker Compose stack and the `cma-sandboxes` Helm chart each start every session's worker in a container or pod of its own. If the team prefers to start the worker by hand, it belongs in a disposable container or VM containing nothing worth protecting.

**Comment 3: split the deployment.** The security model for self-hosted sandboxes suggests a separate workspace and environment per trust boundary. Self-hosted Managed Agents asks for more: every trust level gets its own deployment, meaning its own servers, database, and sandboxes. These two user groups need two.

**Comment 4: review dynamic workflows.** This feature lets agents write scripts that execute in the server's own process, outside any sandbox. It is on by default, so worker isolation alone does not cover all agent-written code. Review how workflows run on the server before launch.